The OpenAPI JSON document `endpoints.json` on Zoom's developer site is the canonical source for the Zoom AI Companion API endpoints, according to the `ai-companion.md` reference in the rest-api skill of the Zoom plugin for Claude. Its address is:

```
https://developers.zoom.us/api-hub/ai-companion/methods/endpoints.json
```

The plugin, part of Anthropic's knowledge-work-plugins repository, keeps an endpoint inventory that mirrors this official Zoom API Hub document.